**My async scraper's first reply includes the first few paragraphs it fetched. Is that a problem?**

Yes, for two reasons. Those paragraphs come from a source you don't control, and such text should stay out of an async call's first running result (the `tool_result` with `"status": "running"` that your application sends right away on the Claude API).

Length and tone are the second issue. On models that support async tools, content that reads like a final outcome can lead Claude to treat the call as finished. Keep that first result brief: say the work is still running and include an identifier such as a job ID. The scraper's actual output belongs in late results, the `tool_result` blocks you send afterward for the same call.